Choosing what happens after a termination review is left to the lawyer in Anthropic's employment-legal plugin. Claude is instructed to finish by laying out options tailored to the review's results, beginning from five defaults (draft the X, escalate, get more facts, watch and wait, something else) that can be changed to fit. This closing set of options is the next-steps decision tree, defined under `## Outputs` in the plugin's CLAUDE.md and required by the `termination-review` skill in the claude-for-legal repository.